The repository github.com/anthropics/axt-verify holds `axt-verify`, the open-source program Anthropic provides for checking an organization's Access Transparency transparency log, which is in beta. It builds to a single Go binary that you operate on your own infrastructure, and its job is to show that no Access Transparency event was removed or altered after being committed to the log. Installation needs Go 1.27 or newer:

```bash
go install github.com/anthropics/axt-verify/cmd/axt-verify@latest
```